**Running without compaction**

Compaction, the Claude API's beta `compact_20260112` context edit that summarizes older turns, is not always required for an agent to finish. Without it, an agent can complete its task as long as the context window is large enough to hold everything. The cost is that each turn pays to process the entire accumulated context. The same run on a smaller context window would be cut off mid-task. In the Claude Cookbook tutorial of March 20, 2026, the unmanaged baseline completed, but only after climbing to 335,279 tokens.